An agent whose `advisor`, `subagents`, or `workflows` setting was removed from a Terraform configuration still holds its earlier value, because the Anthropic Terraform provider doesn't treat removal as switching the setting off. To stop a Claude Managed Agents agent from using one of these `multiagent_20261001` features, keep the setting in the configuration and put `disabled = {}` in it. This example turns off `subagents`:

```hcl
multiagent = {
  multiagent_20261001 = {
    subagents = { disabled = {} }
  }
}
```